A platform engineer at a media company runs the firm's systems on AWS. His team wants to add Claude, and he hopes to find a partner that understands both AWS and Anthropic so he does not have to hire two firms.

Caylent, listed in the Preferred tier of the Claude Service partners page, claims both kinds of expertise. Its entry names three designations: AWS Premier Tier Services Partner, Anthropic Preferred Services Partner and AWS Managed Services Provider. Caylent says it combines deep Anthropic and AWS expertise with proprietary accelerators and an agentic delivery system, and it describes itself as an operating partner that customers trust to build, run and evolve intelligent systems at scale.

Two of the three designations concern AWS and one concerns Anthropic, which covers both sides of his question. All of this is Caylent's description of itself.